**Why a command that ran in the cloud might be missing on your machines**

An agent's bash call can only use software that exists in its sandbox. When Claude Managed Agents (beta) tools run on your own infrastructure, that software is limited to what your worker, the program executing those calls, provides. A language runtime or utility that was simply present in Anthropic's container is now something you have to supply. The cloud feature you leave behind with a self-hosted sandbox is its set of preinstalled runtimes and packages.